**division:read:admin**

`division:read:admin` is a Zoom classic OAuth scope described as "View divisions". The Zoom plugin in Anthropic's `knowledge-work-plugins` repository lists it under the Zoom User category of its classic OAuth scopes reference, `classic-scopes.md`. Three APIs are associated with it: List divisions, Get a division and List division members. The APIs that create, update, assign or delete a division are listed under a different scope.